A supervising physician at a Medicare Advantage plan disagrees with a suggested outcome on a request and needs to know where he can change it before anything goes to the doctor's office.

That point comes in Subskill 2, Decision & Notification, the second stage of the prior-auth-review-skill in Anthropic's anthropics/healthcare repository. Claude follows `references/02-decision-notification.md`. It loads the assessment produced by Subskill 1 (Intake & Assessment), and the recommendation is then confirmed or overridden. After that step, Claude generates content specific to the decision, creates a provider notification letter and documents the audit trail.

Two files come out of this stage: `waypoints/decision.json`, holding the final decision, and `outputs/notification_letter.txt`, holding the provider notification. The skill estimates 1-2 minutes for Subskill 2.